An IT administrator at a plastics moulder is asked to approve a tool for the morning numbers. She wants to know what it needs, which systems it reads and whether it changes any of them.

For the `daily-production-report` skill in the Claude for Manufacturing plugin, the requirement is a consolidated dataset from the `data-consolidate` skill, which is its primary input. It runs on export-only data, so connectors are optional, and it writes nothing to any system of record.

When connected, it reads the ERP (the business system, either Oracle NetSuite or Infor M3) for standard cost and open work orders. It also reads a connector to the CMMS, the maintenance management system, for maintenance work orders in progress. Limble is the worked example. Without a CMMS connector, the skill uses the maintenance export instead.